The Zoom plugin's Video SDK Flutter preflight runbook, in anthropics/knowledge-work-plugins, has a check named "Confirm Cleanup + Upgrade Posture". For cleanup, it says to leave or end the session, release helper and client resources, and remove listeners so that callbacks are not duplicated on rejoin. For upgrades, it says to re-check SDK version compatibility before deployment updates.